**Q: We're launching to outside users and need to move our org from Internal use to Customer use. I thought that direction was always self-serve in the Verification Portal. Is it?**

Not in every case. Anthropic support handles some switches from **Internal use** (only your team uses Claude) to **Customer use** (people outside your business use your product or service). Examples include organizations whose company accepted the terms for Enterprise Frontier Safeguards, which is in beta, organizations with Cyber Verification Program access, and organizations with any form of zero data retention.

If yours fits one of those, go through support. The switch ends access that's only for internal use and can block some requests.